An online tutoring app sees its bill jump on days when students stop to work a problem on paper. Most replies come quickly, but roughly one turn in ten follows a break of many minutes.

The app uses the Claude API's prompt caching, which stores the repeated start of a prompt, at the 5-minute duration. A longer break lets the entry expire, and the prefix must be written again. The 1-hour duration is the setting to consider.

In Anthropic's 20-issue triage measurement on Claude Sonnet 5.5, with pauses of 6 to 32 minutes before 10% of turns, the 5-minute setting cost 54% more than the 1-hour setting. With 5% of turns paused it averaged 5% more, which is within run-to-run variation. The developer should count how many request gaps exceed five minutes and choose the duration from that share.